Service accounts are the identities under which Claude Tag acts in Slack channels. Claude uses service credentials of its own rather than the account of the person who tagged it. On Slack itself, Claude appears as the Claude app. Code work goes through the Claude GitHub App. Every other connected tool uses a service account, and the credential for that account is held by a connector that an admin adds.